**`@claude review` restores full coverage**

Posted as a new top-level comment on an open GitHub pull request, `@claude review` starts a single Claude Code Review that covers the whole pull request again.

```text
@claude review
```

That review reports the kinds of findings that an automatic re-review, such as one started by a push, leaves out: findings on code unchanged since the last review, nits (minor issues) and pre-existing bugs. The commenter needs write, maintain, or admin permission on the repository.